Answering questions about systems, writing architecture docs, working with an organisation's catalog, reviewing the health of an agent setup, handling extensions and changing incidents are each assigned to a separate skill, named `architecture`, `architecture-author`, `catalog`, `doctor`, `extensions` and `incidents` respectively. A `SessionStart` hook, which runs at the start of a session, accompanies them. Together they make up the listed contents of the incident.io plugin for Claude.